Tom's finance colleague has asked what the team's ad-management service costs and whether it caps usage. Tom also has an ad account that will not connect. None of these questions concern a campaign; they concern the service itself.

The Adspirer Search Ads plugin for Claude includes a skill for that purpose, `adspirer-search-docs`, which answers questions about Adspirer. Its topics are pricing, plans, quota and tool-call limits, what Adspirer can do, connecting an ad account, supported platforms and AI clients, security, and troubleshooting. The finance questions fall under pricing, plans, and quota and tool-call limits. Tom's connection problem falls under connecting an ad account and troubleshooting. Campaign work belongs to other skills in the plugin, such as `adspirer-search-google-ads`.